Kenji's front-end team has its own style checker written for Node. He wants a teammate to type one slash command in Claude Code, pass it a target, and get Claude's suggestions based on what the checker reports.

The command-development reference in the plugin-dev plugin (anthropics/claude-plugins-official) has a pattern for running a script that ships inside a plugin:

```markdown
---
description: Run custom linter from plugin
allowed-tools: Bash(node:*)
---

Lint results: !`node ${CLAUDE_PLUGIN_ROOT}/bin/lint.js $1`

Review the linting output and suggest fixes.
```

The YAML frontmatter at the top sets `allowed-tools: Bash(node:*)` so the command may run Node through bash. The line with `!` and backticks executes the script. `${CLAUDE_PLUGIN_ROOT}` resolves to the plugin directory's absolute path, and `$1` is the first argument the teammate supplies. The final sentence asks Claude to review the output and propose fixes.